Beta headers are not available through Claude for Foundation Models, the Swift package that makes Claude a server-side language model in Apple's Foundation Models framework. The package is itself in beta, but that status does not bring beta header support with it. It surfaces the Messages API capabilities that the Foundation Models provider protocol can express, and beta headers have no representation in that protocol.